`/setup-zoom-oauth`, `/build-zoom-meeting-app` and `/build-zoom-bot` are slash workflows in the Zoom plugin for Claude, each implemented as a skill under `skills/`. The first, `/setup-zoom-oauth`, chooses the auth model, scopes and redirect flow for a Zoom app. With `/build-zoom-meeting-app`, the user builds an embedded or managed Zoom meeting flow. The third, `/build-zoom-bot`, covers bots, recorders and real-time meeting processors.